While filling in a request template in her team's HTTP testing tool, Mei-Ling, a QA engineer, reaches the headers tab and has to mark which entries are optional for a call that fetches one group's details from the Claude API.

That call is Get Compliance Group, `GET /v1/compliance/groups/{group_id}`, and two request headers are listed for it. `anthropic-version` is a string, with the example value `2026-10-21`. `x-api-key` is also a string, and it is the one marked optional.

So her template includes `anthropic-version` and flags `x-api-key` as optional. A request without `x-api-key` can look like this one, which carries the compliance API key in an `Authorization` header:

```bash
curl https://api.anthropic.com/v1/compliance/groups/$GROUP_ID \
    -H 'anthropic-version: 2026-10-21' \
    -H "Authorization: Bearer $ANTHROPIC_COMPLIANCE_API_KEY"
```